Every Sunday, Marguerite copies amounts from receipts and payment confirmations into a spreadsheet for her pottery studio. Her nephew, a developer, wants this to happen as each message comes in, and he is building on the email-agent demo in anthropics/claude-agent-sdk-demos.

The demo's UI State and Components Specification includes a matching example: the Finance Email Tracker, a listener (an event-driven TypeScript script) that automatically tracks expenses and income from emails. Its `ListenerConfig` sets five fields:

```typescript
export const config: ListenerConfig = {
  id: "finance_email_tracker",
  name: "Finance Email Tracker",
  description: "Automatically tracks expenses and income from emails",
  enabled: true,
  event: "email_received"
};
```

The `id` is `"finance_email_tracker"`, while `name` and `description` hold readable text. The listener is switched on with `enabled: true`, and `event: "email_received"` ties it to arriving mail. For a tracker of his own, the nephew fills in those same five fields.